# Questions about the scheduled reviewer's log

These answers concern the Claude Cookbook's scheduled repository reviewer, a read-only agent on the Claude Agent SDK for Python that pins the model `claude-sonnet-5` and requests its reply through `output_format={"type": "json_schema", "schema": schema}`.

**The log shows almost no narration. Did the agent do anything?**
Sparse text is normal. A structured-output run usually emits little prose, and it may narrate only a line or two before calling tools. The verdict and finding lines are printed from the schema-validated payload, so they do not depend on streamed text.

**Why does a line end in `...`?**
The helper `clip` cut it. Printed blocks are capped so that a single long reply cannot swamp the log, and the marker makes the cut visible:

```python
TEXT_LOG_CHARS = 400

def clip(text: Any) -> str:
    printable = "".join(char if char.isprintable() else " " for char in str(text))
    flat = " ".join(printable.split())
    return flat if len(flat) <= TEXT_LOG_CHARS else flat[:TEXT_LOG_CHARS] + "..."
```

**What does `REVIEW-CYCLE-INCOMPLETE` mean?**
The SDK raised `ResultError`, as it does when a run exceeds `max_turns` or `max_budget_usd`. The review run caught the error, printed that one line and re-raised.

**Is searching for a failure line enough to detect failed runs?**
No. Some failures produce no terminal result at all, for example a CLI process killed partway through or a connection that never opens. Those raise their own exception type, which passes straight through `except ResultError`, so no failure line is written. Two signals hold for both kinds of failure: the exit status is non-zero, and the completion line is missing.